Preparing a memo for an investment committee often means opening multiple browser tabs for data, pasting metrics into a spreadsheet, and building a Word file by hand. An analyst can hand that whole sequence to Claude instead. In one conversation, the analyst asks in plain language for the figures, Claude pulls them from connected financial platforms, returns analysis with citations to its sources, and produces a committee-ready Word memo. This relies on capabilities offered to Claude Enterprise customers, and a firm may need its own subscription or license with each data provider it connects.